Making new objects in Pushwoosh from an AI client is handled by tools whose names identify the object. Dashboards have `create_dashboard` and `create_dashboard_widget`, applications have `create_application` and `create_application_group`, and accounts have `create_account_group` and `create_account_invite`. The list also holds `create_campaign`, `create_cloud_page` and `create_api_token`. These nine creation tools are part of Pushwoosh ManyMoney, a plugin in the Claude marketplace.